Late on a Friday, the developer of a bike-repair chatbot copies all of the agent's old model options into an update for a different Claude model. The call fails with a 400 error, and the worry is that the live agent is now half changed.

In Claude Managed Agents (beta), when a model update includes a setting that the new model doesn't support, the API returns a 400 error and leaves the agent as it is. The chatbot's agent keeps its old model and settings.

The settings that the `model` field can hold beside the ID are `effort`, `speed` and `inference_geo`. Find the unsupported one, change or remove it, and send the update again, for example with `client.beta.agents.update()` in Python. A removed setting is reset: `speed` becomes `"standard"`, for instance. An advisor model that doesn't pair with the new model also causes a 400 error.